Somewhere in a hiking-trail advisor's growing chats, the Claude API prompt cache keeps breaking. The developer has captured request bodies but sees differences everywhere and cannot tell which one matters.

Payload diffing sorts them out. Log the full JSON body of several consecutive requests and remove the `cache_control` markers, which move between requests without invalidating anything:

```python
def strip_markers(node):
    if isinstance(node, dict):
        return {k: strip_markers(v) for k, v in node.items()
                if k != "cache_control"}
    if isinstance(node, list):
        return [strip_markers(v) for v in node]
    return node
```

Then compare adjacent pairs. The newly appended turn at the end is a legitimate difference. What must be byte-identical is the overlap: the earlier request's prompt should reappear unchanged as a prefix of the later one. The first difference remaining inside that overlap is the invalidation point.